The Turkish Airlines MCP App for Claude names eight tools in its Claude marketplace listing:

- `flight-status`
- `flight-status-by-route`
- `search_flights`
- `search_inbound_flights`
- `get_city_guide`
- `get_airline_promotions`
- `get_booking_details`
- `get_booking_baggage_allowance`

The two status tools are written with hyphens, and the remaining six use underscores. Four of the names begin with `get_` and two begin with `search_`.